The only IT person at a small design studio set up Claude Desktop in a hurry and never gave the deployment an identifier of its own. She wonders what the app has been filing everyone's data under.

The answer depends on the connection. In Claude Desktop on 3P (third-party deployments), the identifier is the key `deploymentOrganizationUuid`, a UUID that the administrator generates. When it is unset, the app uses the organization of the Anthropic sign-in, where the connection has one. Otherwise, local data is stored under a placeholder UUID that other unconfigured deployments share. Telemetry is then tagged either with a value that the app derives from the connection settings or with that placeholder.

She can generate a UUID and set the key, bearing in mind that changing the value leaves previously stored sessions, skills and plugins behind.